**The Pick up where you left off prompt and `bannerBehavior`**

**Pick up where you left off** is a prompt that Claude Desktop on third-party (3P) shows on a new chat or task when it finds earlier Claude sessions on the computer that the user hasn't imported. Its **Start import** button opens **Settings > Import & export**. An administrator can hide the prompt by setting `bannerBehavior` to `off` under `claudeAiImport` in the managed configuration.